**I'm moving from `Anthropic` to `AsyncAnthropic` in Python. My middleware is a plain `def` function, so I figured I could hand the same one to the async client. Will that work?**

It won't, because `AsyncAnthropic` accepts only async middleware. Middleware, the function that runs around each request in the Anthropic Python SDK, needs three changes for the async client:

1. Declare it with `async def` instead of `def`.
2. Await the forwarding step by writing `await call_next(request)`.
3. Use the `AsyncCallNext` type in place of `CallNext`, and `AsyncAPIResponse` in place of `APIResponse`.

Code above the awaited call still runs before the request is sent, and code below it runs once the response has come back.